# Questions about Claude Code's attribution block

**What is the short text at the start of Claude Code's system prompt?**
It is the attribution block. Claude Code prepends it to the system prompt, and it contains the client name and version plus a fingerprint derived from the conversation.

**Does it hurt prompt caching on the Anthropic API?**
No, provided that it arrives unchanged as the first system block. In that case `api.anthropic.com` strips it before processing the request, and first-party prompt caching is not affected.

**Can Claude Code be told to leave it out?**
Yes. With `CLAUDE_CODE_ATTRIBUTION_HEADER=0`, the Claude Code CLI omits the block. The setting is meant for gateways that must reshape system content and for third-party caching compatibility. Anthropic and the cloud providers' Claude endpoints read the block for attribution, so omit it at the client and don't have a gateway strip or move it. The variable is not a privacy control, because on a direct connection the whole request goes to the Anthropic API with or without the block.

**The variable is `0`, yet some requests still include the block. Why?**
Claude Code retains it on auto mode classifier requests when both of the following are true:

* The requests are sent to `api.anthropic.com`, meaning `ANTHROPIC_BASE_URL` is unset or names that host, and no third-party provider is selected.
* The active credential is not an Anthropic profile or federation credential.

The exception needs both conditions at once, and it covers only auto mode classifier requests.